**Q: Our team runs its builds and releases in CloudBees Unify, and I'm curious what an AI agent could actually do once it's hooked up through the CloudBees Unify MCP Server. Does it only look at things, or can it act too?**

It can do both. According to its Claude marketplace listing, the CloudBees Unify MCP Server gives an AI agent direct access to CloudBees Unify, the DevSecOps platform. On the viewing side, the agent can inspect components and environments and review security findings and policy results. On the acting side, it can run and troubleshoot workflows, manage feature flags and their targeting, and orchestrate releases.